At kickoff, an admin deploying Claude Enterprise benefits from a record to show stakeholders: each decision made, or the context gathered for whoever owns it. Claude Academy's deployment course supplies a rollout plan for this purpose, organized lesson by lesson under the five decisions and offered as either a fillable PDF or an editable Word document. The course calls it the work-along companion.